**My service account has an organization role. Doesn't that cover the workspace in my federation rule?**

*It was created with `organization_role="developer"`, and the rule targets our Production workspace.*

One more call is needed. In the Claude Admin API, token exchange for workload identity federation requires the target service account to be in the workspace that the rule names. Add it in Python, where `sa` is the service account and the workspace ID equals the rule's `workspace_id`:

```python
client.beta.organization.service_accounts.workspaces.add(
    sa.id, workspace_id="wrkspc_...", workspace_role="workspace_developer"
)
```

Like other service account operations, this one takes an `org:admin` OAuth token and rejects API keys. The Default Workspace is the exception: the service account is already there, so leave the call out when your rule points to it.